# Design note: Agent SDK failures that raise no exception

An exception handler around an Agent SDK query does not see every failure. Three cases reach application code without any error, and each needs its own check.

**A prompt generator that raises (Python).** If the async generator given to the Python `query()` function raises, the `async for` loop finishes quietly. The sign is an `ERROR`-level log line, `Prompt stream failed; closing stdin: <your exception's message>`, which goes to stderr if logging is unconfigured. Decision: every generator body sits in `try`/`except`, logs the exception with its traceback, and re-raises it.

**An image block without a `source` object.** The calling code sees no error. In place of the picture, Claude gets this note and answers without the image:

```text
[Image could not be processed: image block has no source object]
```

Decision: verify that every image block has a `source` object before the message is sent.

**A successful result with no structured output.** A result message can carry `subtype: "success"` while its `structured_output` field is `None` (Python) or `undefined` (TypeScript). The run finished, but nothing validated came out of it. Decision: application code counts this as a failure and then checks two causes.

1. Claude declined the request. Code detects this when the result message's `stop_reason` is `"refusal"`.
2. No output can satisfy the schema, as with a string whose `minLength` exceeds its `maxLength`. When the field is missing repeatedly, search for contradictory constraints. If none turn up, reduce the schema until outputs validate, then add the constraints back one at a time.